An agency builds a separate Claude-powered booking assistant for each of its salon clients, with one workspace per client. All of them must move to a new Amazon S3 bucket, and the agency wants a script to do it.

The Admin API can change customer-owned storage for Enterprise Frontier Safeguards (EFS), a beta feature of Claude Platform. The script follows this sequence:

1. Register the new bucket, which was created with its own stack or Terraform folder.
2. Activate it.
3. For each workspace that uses the old bucket, send the attach request with the new bucket's ID. If `transcripts_storage` names the old bucket, set it to the new ID in that request.

The script doesn't detach the old bucket first, since new Sealed Safety Data could then go to Anthropic-managed storage. The old bucket and Anthropic's access stay after the switch.